Paybooc, a plugin in the Claude marketplace, suggests three things on top of any discounts shown, according to its listing. The first is Paybooc Shopping Rewards links to partner online stores, which the listing says only this tool can create. The second is each store's reward rate. The third is a QR code for PC.